`/claude-api hillclimb` includes a rule against merging results that cannot be told apart from noise. The workflow tunes a Claude-powered app against a fixed eval and compares the held-out test score at baseline with the test score of the winning round. If the confidence intervals of those two scores overlap, or a paired test over the cases isn't significant, the delta is within noise of zero. The report then says so plainly, recommends not merging the change, and describes what could be tried with more budget.